**One payload, two outcomes across model generations**

Send an identical request with a thinking budget to Claude Sonnet 4.6 and to Claude Opus 5.6, and the Claude API answers the first normally and returns a 400 error for the second. The cause is `thinking.type` set to `"enabled"`, the switch for extended thinking. Claude 4.7 and later models refuse that value. Claude Opus 4.6 and Claude Sonnet 4.6 continue to process it, though the mode is deprecated on both. A successful response on a 4.6 model is therefore no reason to keep the setting; requests in either group should change to adaptive thinking (`"adaptive"`).